**Cache diagnostics: questions and answers on availability and stored data**

Cache diagnostics is a Claude Platform feature that compares two consecutive requests to locate the cause of a prompt cache miss.

*What is its release status, and where does it run?*
Its status is stable. Both the Claude API and Claude Models on Google Cloud (Anthropic managed) support it as stable.

*Which Opus and Sonnet models work with it?*
The supported Opus models are `claude-opus-4-5-20251101`, `claude-opus-4-6`, `claude-opus-4-7`, `claude-opus-4-8`, `claude-opus-5`, `claude-opus-5-5` and `claude-opus-5-6`. For Sonnet, the list is `claude-sonnet-4-6`, `claude-sonnet-5`, `claude-sonnet-5-5` and `claude-sonnet-5-6`.

*Which other models are covered?*
Two Haiku models are supported, `claude-haiku-4-5-20251001` and `claude-haiku-5-5`. So are three Fable models, `claude-fable-5`, `claude-fable-5-1` and `claude-fable-5-2`, and four Mythos models, `claude-mythos-preview`, `claude-mythos-5`, `claude-mythos-5-1` and `claude-mythos-5-2`. That makes twenty supported models in total.

*Does the API keep a copy of my prompt for the comparison?*
It does not. The comparison uses a fingerprint, a lightweight record holding only hashes and estimates of token counts. Raw prompt text never appears in a fingerprint.

*How long is a fingerprint kept, and how is it scoped?*
Retention is for a limited time, and each fingerprint is scoped to your organization and workspace.

*Are fingerprints used for anything else?*
They have no other use beyond the cache diagnostics comparison.

*Is a fingerprint stored for every request I send?*
Only requests that include the `diagnostics` object produce one. That object is the opt-in, and the API stores nothing for requests without it.